**Limited networking with package managers allowed, declared in YAML**

Two lines are enough to describe a Managed Agents cloud environment whose networking is limited but permits package managers. They use the same fields as the request body that creates an environment on the Claude API, so there is no separate file schema to learn:

```yaml
name: summarizer-env
config: {type: cloud, networking: {type: limited, allow_package_managers: true}}
```

Stored in a repo under a path such as `environments/cloud.yaml`, this is an environment file, and `ant apply` in Anthropic's `ant` CLI (2.18.0 or later) creates or updates the environment from it.